Inline content on a custom hillclimb results page is limited to the artifact that a grade depends on, and even that is excluded when the artifact belongs to the test split, the held-out cases. The page is an HTML supplement to `report.html` for an eval hillclimb on a Claude app. Transcripts, tool results and other large artifacts are kept as links. Inlined, they would multiply by cases x reps x rounds, where reps are repeated runs of a case, and the page would balloon.